After a merger, a sporting-goods distributor keeps some files on AWS and some on Google Cloud. The developer of its internal warranty-claims sorter wonders which side can hold the safety data, and why the bucket a colleague just added isn't selectable when creating a workspace.

Enterprise Frontier Safeguards (EFS), a beta offering on Claude Platform, requires customer-owned storage, meaning a bucket that the organization provides. Setup covers Amazon S3 and Google Cloud Storage, and each provider has its own steps, so the team follows the ones for the cloud it picks.

Whichever provider hosts it, a bucket becomes usable by workspaces only when **Test setup** passes. That result is the first thing to check if the bucket can't be selected during workspace creation in the Claude Console. If the bucket passed and the problem remains, the distributor should contact its Anthropic account team.